A consultant hears the same complaint from three department heads at a client: necessary chores eat the week. He wants to compare their situation with that of a large company before it brought in an AI model.

HubSpot's Claude case study describes that starting point as too much manual work competing for too little time. Before adopting Claude, HubSpot's engineers spent significant hours on migrations and maintenance, work that was necessary but didn't directly add customer value. Marketing teams created endless content assets while struggling to keep context consistent across campaigns. Customer success managers wanted to give personalized guidance but couldn't scale it beyond their highest-priority accounts. Engineering had an added obstacle: a distributed codebase of thousands of services interacting daily, where the learning curve slowed large-scale migrations and work on unfamiliar code.